**Q: What does the default version of the Monday growth brief actually look like?**

By default, the marketing-monday skill in Anthropic's Small Business plugin has Claude render the brief as a visual artifact, which is a one-page HTML document in the house style that mirrors the merged brief. Growth stat tiles show the headline numbers. A sentiment-themes panel carries verbatim customer quotes. A competitor-changes list is dated, with items labeled observed vs. inferred. The three-actions panel comes last. This page does not replace the summary in chat: the skill says the chat summary stays, and that the artifact is "additive, never the only copy."